**Q: I run our Claude Enterprise org and want to change how plugins in one of our marketplaces get installed by default. Is there an API call for that? Could I also point it at a marketplace one of our members keeps for themselves?**

Yes to the first part. The Update Plugin Marketplace endpoint in the Claude API's Plugins API sets the default installation setting of a plugin marketplace that your organization owns:

```
POST /v1/organizations/plugin_marketplaces/{marketplace_id}
```

You pass the new default in the body as `default_installation_preference`. The second part won't work: a member's personal marketplace can't be updated through this endpoint, and the request comes back with HTTP 403. Stick to the organization's own marketplaces. The Plugins API is limited to Claude Enterprise organizations without HIPAA readiness enabled.